# Lookup guide: how long does Compliance API data last?

Data that can be reached through Anthropic's Compliance API has its own retention model, separate from the legacy zero data retention (Legacy ZDR) and HIPAA arrangements for the Claude API. To find the period, first identify the kind of data.

| Kind of data | Origin | Retention |
|---|---|---|
| Activity Feed | The Compliance API's feed | 6 years |
| Chats, files, projects | claude.ai | The organization's retention policy, unless a user deletes the content sooner |
| Local session transcripts | Sessions on users' machines, in apps such as Cowork and Claude Code | 6 years by default, or the organization's finite custom conversation retention period |
| Remote session transcripts | Cowork in the cloud, Claude Tag | No default retention period |

**Where is the policy set?** In claude.ai, open **Organization settings** and then the Data and privacy page. That one setting governs claude.ai content and, when it holds a finite custom conversation retention period, replaces the 6-year default for local transcripts.

**Is the Cowork session local or remote?** Cowork appears in two rows. A session on a user's machine produces a local transcript, and Cowork in the cloud produces a remote one.

**Does an arrangement change what is captured?** Check two cases for local sessions:

- When ZDR is in effect for a local session, the Compliance API does not capture that session.
- When the organization has HIPAA readiness enabled, capture of local sessions is limited to Cowork and Claude Code, and their transcripts are stored for 30 days.